Kwame, a wedding photographer, uses Claude Max for client correspondence and shot lists. He pays for extra usage in busy months but tracks the cost in a spreadsheet and tops up his balance by hand whenever he remembers.

Claude's usage credits, the pay-as-you-go balance for Pro, Max, and Ultra plans, come with controls that replace that routine. In Settings > Usage, he clicks "Adjust limit" to set a monthly spend limit, the most he is willing to spend on credits each month, or selects "Set to unlimited" to have no spending restriction. Auto-reload purchases more credits automatically when his balance drops below a threshold he chooses; it is only available on the web. Usage alerts notify him when he is approaching his usage credit limits.